Custom tools stop being executed as soon as the event loop exits, in the usual TypeScript shutdown pattern for Claude Managed Agents (beta). An early exit on a stream that closed mid-turn therefore takes the session tool runner (`client.beta.sessions.events.toolRunner`) down too, so the loop must reconnect until the turn finishes. That developer-written loop, `followSession`, forwards an abort signal to its requests, and an `AbortController` named `stop` is aborted in `finally`:

```typescript
async function runTools() {
  for await (const call of runner) if (call.isError) console.error(`${call.name} failed`);
}
const stop = new AbortController();
try {
  await Promise.all([runTools(), followSession(stop.signal).finally(() => runner.abort())]);
} finally {
  stop.abort();
}
```